`message = stream.get_final_message()`, placed inside a `with client.messages.stream(...)` block, fetches a long Claude Messages API answer whole in the Anthropic Python SDK. Once the block has ended, the code loops over `message.content`, tests `block.type == "text"` on each block, and prints `block.text` only for the blocks that pass.

```python
client = anthropic.Anthropic()

with client.messages.stream(
    max_tokens=128000,
    messages=[{"role": "user", "content": "Write a detailed analysis..."}],
    model="claude-opus-5-6",
) as stream:
    message = stream.get_final_message()

for block in message.content:
    if block.type == "text":
        print(block.text)
```